The tool runner in the Anthropic PHP SDK is a beta feature for tool use with Claude, invoked through the client's beta namespace:

```php
$client->beta->messages->toolRunner()
```

It has a platform limit. Through at least SDK version 1.22.0, `MantleClient` (Amazon Bedrock) and `Foundry\Client` (Microsoft Foundry) have no `->beta`, so the call above is out of reach on them and the manual tool loop takes its place. The Agent SDK is a separate matter: it is not available for PHP.